**Taking a build tool out of service mid-conversation**

The build server behind your custom tool has been shut down, and Claude should no longer call it. Earlier in this Claude Messages API conversation you answered that tool through async tools, so removing it from `tools` would cause a 400 error. Leave the definition in place. If the model lacks mid-conversation tool changes, answer each further call with `status: "failed"` and text explaining that the tool is no longer available. If the model has that beta feature, withdraw the tool with a `tool_removal` block.